Before writing custom instructions for a PDF or Word task, or for Excel and PowerPoint work, a developer can check what Anthropic already supplies for Claude. Those four document formats are covered by ready-made packages that are offered in the Claude API, on claude.ai and on some cloud platforms. Anthropic calls them pre-built Agent Skills, in contrast to the custom Skills that developers create.